**Making "off" the default for Slack channels**

An admin can stop Claude in Slack channels by default while letting individually enabled places continue. A channel whose enable switch is on, or whose workspace's enable switch is on, still gets responses, and members with a connected Claude account keep their direct messages. The Claude Tag control that behaves this way sits first on the **General** tab of the **Slack** page and is called **Respond in all channels**. Most Team organizations see **Respond in channels** there instead.